Retry, rename, or add a version? For a plugin name clash in the Claude Enterprise Plugins API, the error code decides. Backoff suits a `409` lacking `error_code`, caused by a same-name upload to that marketplace still running or by a plugin the API does not list. After more than a few minutes, change the manifest `name`. For `plugin_name_taken`, check first whether your own earlier try was stored. Someone else could own the plugin in `details.plugin_id`, so upload a version there only when it is your intended target, and rename when it is not or the field is missing. Both come from `POST /v1/organizations/plugins`.